Running a script, or giving Claude text or tools, is how skills, status lines, MCP servers, and settings hooks (the hooks configured in a settings file) extend Claude Code from the outside. When a settings hook, a skill, or an MCP server already covers your need, weigh it against a mod before you start writing. Some things are out of reach for those outside options, and they call for code that runs inside Claude Code. That code is a mod, a plugin made of JavaScript or TypeScript event handlers.